**Which exception should my tests expect for duplicate credentials?**

*I maintain matching Python and TypeScript test suites for our Claude API client factory. Same error type in both?*

No, they differ. The Python `anthropic` SDK v2 raises `ValueError` when a client receives two or more credentials, such as an API key and an authentication token. The TypeScript `@anthropic-ai/sdk` v1 throws a `TypeError`.

Test two places in each language. The check applies to the constructor and also to a single copy call: `copy()` or `with_options()` in Python, `withOptions()` in TypeScript.

Add a passing case for empty values, because they aren't counted. Python ignores `None`, and TypeScript ignores both `null` and `undefined`, so one real credential next to an empty one is accepted.